Receiving new Claude Desktop versions sooner is a matter of one setting, provided the app is v4.29.0 or later. Open **Settings > This computer > System**, or **Settings > Desktop app** when **This computer** isn't in the menu. There, choose **Latest** in place of **Stable** for the setting named **Release channel**.